**I was going to pull last quarter's balances from Asset Balances V2 in TRES Finance using Time Capsule. That works, right?**

No. The tres-report-advisor skill in the TRES Finance plugin for Claude Code states that Asset Balances V2 does not support Time Capsule, the TRES option that rebuilds balances for a past date. V2 (`RAW_BALANCES_V2`) shows current balances in a cleaner layout for sharing. For a historical lookup you have two other routes. The first is Asset Balances with Time Capsule, which reconstructs the figures. The second is Asset Balances - Archives, which is commit-based and reads from a stored commit snapshot. Pick one of those two for last quarter's numbers.